A neuroscientist asks Claude to rerun an analysis on his office desktop, which he left after lunch. Nothing runs, and a line above the message box shows **Can't reach** followed by the desktop's name.

That notice appears when Claude Science (beta, paid Claude plans) can't run code on your own computer because it can't connect to it. Three things must be true of the computer:

* It's awake.
* It's online.
* The Claude desktop app is open on it.

A desktop that went to sleep fails the first check. If all three hold and the notice remains, a VPN or firewall may be blocking the connection. Once he has dealt with the cause, he selects **Try again**.